**Q: MCP sampling messages: text only?**

Five kinds of content block are supported, each identified by its `type` value: `text`, `image`, `audio`, `tool_use` and `tool_result`. A message in Model Context Protocol (MCP) Sampling, the feature that lets a server request a model completion through the client, holds one block or an array of them in its `content` field.

You cannot combine them freely, because message content constraints apply. A user message that contains `tool_result` blocks MUST contain only tool results, so putting a text, image or audio block in the same message is invalid. Note also that Sampling is deprecated as of protocol version `2026-07-28`, and new implementations SHOULD NOT adopt it.